Having finished working out what a stock is worth, a valuation analyst needs to know which worksheet feeds which visual. Task 4 (Chart Generation) of the initiating-coverage skill in Anthropic's anthropics/financial-services repository maps six required charts to the tabs added in Task 3, Valuation.

chart_28 DCF Sensitivity, where DCF means discounted cash flow, comes from the Sensitivity Analysis tab. chart_29 DCF Waterfall uses the Enterprise Value components on the DCF tab. The Comparable Companies tab supplies both chart_30 Trading Comps Scatter and chart_31 Peer Multiples. The Valuation Summary tab supplies chart_32 Valuation Football Field, a horizontal bar chart of valuation ranges, and chart_33 Price Target Scenarios, which can instead be calculated from scenarios.

Two of the six, chart_28 and chart_32, are mandatory and must be present. Task 3 has to be complete before Task 4 begins.